Shoppers ask a mall directory kiosk on Claude Fable 5.1 where a store is, read one line and walk away. A replay of real sessions shows no lost reasoning, and the developer must decide how to word the report.

The test concerned preserved thinking: the Claude API validates each replayed `thinking` block against the conversation that produced it and, in `drop_block` mode, drops blocks whose earlier history was edited. Zero dropped blocks is the wanted result only when the tested conversations replay thinking on most turns. On any other set, the zero is a broken measurement.

Claude Fable 5.1 at its default effort often answers short turns with no thinking block. If the kiosk's production traffic really carries little thinking, the report says so as a finding about exposure to the check, not as a pass. Testing the code itself takes a capture whose assistant turns hold thinking.